With nine changes identified for a hospital scheduling assistant, a tech lead needs an order to do them in. The Worklist section of `skill/templates/PLAN.md`, in Anthropic's single-agent-loop-kit repository, sets one: merges first, then folds, then as-tool changes. In the kit's terms, a merge combines subagents that always run together, a fold turns a subagent into a skill and tools in the main agent, and subagents that earn their own context are kept and called as tools. Inside each group, the highest traffic goes first. Each change takes one line:

```
- [ ] 1. `<change>` · variant: · compared with: · result:
- [ ] 2. `<change>` · variant: · compared with: · result:
```

When the product owner chooses to do item 5 before item 2, the tech lead follows the template's instruction for a list taken out of order and says so in the worklist.